An invoicing service written in Go lets Claude call a small function that sums two line amounts. The developer has described the function and now tries to place that description directly in the request's list of tools, but the types don't line up.

The missing step in the Anthropic Go SDK is a wrapper. A custom tool definition is an `anthropic.ToolParam`, while the `Tools` field of `anthropic.MessageNewParams` takes a slice of `anthropic.ToolUnionParam`. That union type has an `Of*` field for each kind of tool, and a `ToolParam` goes in `OfTool` as a pointer:

```go
// addTool is an anthropic.ToolParam
tools := []anthropic.ToolUnionParam{{OfTool: &addTool}}

resp, err := client.Messages.New(context.Background(), anthropic.MessageNewParams{
    Model:     "claude-opus-5-6",
    MaxTokens: 16000,
    Messages:  messages,
    Tools:     tools,
})
```

The ampersand matters, since `OfTool` receives the address of the definition. With the wrapper in place, the invoicing service's tool is ready to travel with each Messages API request.